**I want to point Claude Code at a sketchy repo I found. Bash sandboxing is on, so I'm safe from anything malicious in there, right?**

No. Bash sandboxing, which runs Claude's shell commands under operating system limits, isn't a security boundary in Claude Code. Anyone who can choose the commands Claude runs can get around it, and a malicious repository is one example of how someone gains that influence. One route is to have Claude rerun a command outside the sandbox, where the limits don't apply.

The feature is suited to catching accidents, such as a command deleting files in the wrong folder. If you need to restrict what Claude Code itself can reach, run Claude Code inside a container or a virtual machine.